How many entries does the agent's list hold? For a Claude Managed Agents (beta) agent still on the older `coordinator` type, that question picks the way to remove its advisor, the model it consults mid-turn. If other agents are listed beside the advisor, send the `multiagent` block again under the same `coordinator` type, with `agents` containing everything except the advisor entry. If the advisor stood alone in `agents`, the update is `"multiagent": null`. Neither route changes the type to `multiagent_20261001`, a change that would discard `agents` and switch `subagents` and `workflows` on.